**Letting a Claude-backed ReAct agent call a query engine**

A LlamaIndex query engine over a document becomes callable by an agent once it has a tool name and a description of what it provides. The Claude Cookbook's March 2024 Python notebook names its two such tools `lyft_10k` and `uber_10k`, and builds the agent with `ReActAgent.from_tools`, exactly as it does for calculator function tools. The name and description live in `ToolMetadata`, and the wrapper class is `QueryEngineTool`. In this snippet, `uber_engine` queries Uber's 2021 10-K filing and `llm` is the Claude LLM.

```python
from llama_index.core.agent import ReActAgent
from llama_index.core.tools import QueryEngineTool, ToolMetadata

query_engine_tools = [
    QueryEngineTool(
        query_engine=uber_engine,
        metadata=ToolMetadata(
            name="uber_10k",
            description=(
                "Provides information about Uber financials for year 2021. "
                "Use a detailed plain text question as input to the tool."
            ),
        ),
    ),
]

agent = ReActAgent.from_tools(query_engine_tools, llm=llm, verbose=True)
```